**Which type and which toggle for a tunnel connector?**

Two choices can give an Owner pause while adding a server from a Claude Enterprise MCP tunnel. If a type is requested after selecting the custom connector option, the answer is **Web**. After the URL, name and authentication settings are filled in, **Tunnel OAuth configuration** stays off when clicking **Add**. All of this happens in claude.ai at **Organization settings > Connectors**, starting from **Add** or **Add connector**. Check first whether the authorization server is internal or blocks Anthropic by source IP, because some of those cases follow other steps.